The Claude Mobile Apps run on iOS and Android. They offer voice mode, dictation, widgets and shortcuts. In a Claude Enterprise deployment, the mobile apps are one of several ways for members to reach Claude, alongside Claude Desktop, which can be deployed on Windows and macOS, and Claude in Chrome, which is the browser extension.